**Q: What does `AnthropicGoogleCloud` actually do for me, and which package ships it? I write mostly Python with some TypeScript.**

`AnthropicGoogleCloud` is the SDK client for Claude Models on Google Cloud (Anthropic managed), the Claude API run by Anthropic and reached through your Google Cloud project. It takes care of two jobs: resolving your Google credentials, and building the base URL from your project, location, and workspace ID. The client is in beta.

In Python, install the `anthropic` package with the `google_cloud` extra:

```bash
pip install -U "anthropic[google_cloud]"
```

TypeScript has a dedicated package for it:

```bash
npm install @anthropic-ai/google-cloud-sdk
```

The class name is `AnthropicGoogleCloud` in both languages.